**Can an Admin API key change a Workspace's inference data privacy?**

An Admin API key can make just one such change in the Claude API: setting `safeguards_storage` to `none`. Two conditions must both hold, namely that the organization is on zero data retention and that no storage gets detached by the change. Every other change calls for an OAuth token or an API key owned by a user or a service account. These rules govern the `inference_data_privacy` parameter of Update Workspace (`POST /v1/organizations/workspaces/{workspace_id}`), a beta field that needs `efs-2026-10-01` in `anthropic-beta`.